For compatibility, the Python Agent SDK offers a weaker nested form of its command sandbox. This weaker mode is opt-in, because the setting behind it is `False` unless you change it. That setting is the `enableWeakerNestedSandbox` boolean, one of the keys declared on the `SandboxSettings` `TypedDict` that describes sandbox behavior.

```python
sandbox_settings = {
    "enabled": True,
    "enableWeakerNestedSandbox": True,  # default is False
}
```